`ant profile set base_url` changes the base URL stored in an `ant` CLI profile. It is needed after an `org:admin` login for the Anthropic Terraform provider (`anthropics/anthropic`, beta) on the Claude API, because a profile that already exists keeps the base URL of its first login. Run it once the login to the `admin` profile is done:

```bash
ant profile set base_url https://api.anthropic.com --profile admin
```